Aisha coordinates research at a university lab and is checking whether a language model can reason over the lab's project notes through a colleague's tools. Her questions so far only ask it to repeat a title or a name, and she wants formats that demand more thought.

According to the MCP Server Evaluation Guide in Anthropic's anthropics/skills repository (mcp-builder skill), questions that evaluate an MCP server, the provider of an LLM's tools, must require deep understanding rather than surface-level knowledge. The guide offers two optional formats. A question may pose a complex idea as True/False, requiring evidence to decide. It may instead use multiple choice, where the LLM must search different hypotheses. Aisha writes one of each: a True/False claim about why a finished experiment changed methods, and a four-option question in which the LLM has to investigate each candidate explanation in the notes.